A nationwide furniture-assembly service plans to put Claude-written troubleshooting steps into every technician's app. Finance projects that Claude API spend could pass $200,000 in peak months and asks whether anything would cut it off.

It depends on the organization's usage tier. The Scale tier has a monthly spend cap of $200,000 USD, the largest of the three capped tiers; Start stops at $500 USD and Build at $1,000 USD. Once a Scale organization reaches the cap, API usage pauses until 00:00 UTC on the first day of the next month, unless it requests a higher limit sooner.

The Custom tier works differently. An organization on Custom has no monthly spend cap, and its limits are arranged with its account team. A peak month above $200,000 exceeds Scale's cap, so the service needs a higher limit in place beforehand.